**Which highlighted text goes with a message sent early?**

While Claude Code is still rewriting her test suite, a QA engineer spots an odd method in IntelliJ IDEA. She highlights it, types "explain this next", and presses `Enter`. Then she wants to keep reading and select code elsewhere, but she holds still for fear that the follow-up will point at the wrong lines.

She can move on. When Claude Code is connected to a JetBrains IDE, it includes the editor selection as context on each prompt. A message queued while Claude works keeps the selection she had when she pressed `Enter`, whatever she selects afterward.

The same rule sets the order of steps: she highlights the code first and presses `Enter` second, because a later selection doesn't change the queued message.